**Q: A teammate sent me a long `ant beta:sessions:events list` command for reading an agent's reply. What does each flag do?**

Here is the `ant` CLI command for reading a Claude Managed Agents conversation once the agent has replied:

```bash
ant beta:sessions:events list \
  --session-id session_01JZCh78XvmxJjiXVy3oSi7K \
  --type user.message \
  --type agent.message \
  --transform 'content.0.text' \
  --raw-output \
  --format auto
```

`--session-id` identifies the session. Every `--type` names one event type to list, so repeating the flag gets you both the user's messages and the agent's. With `--transform 'content.0.text'`, the CLI picks out the text of the first content block of each message, and only that block. `--raw-output` drops the quotes around that text. Finally, `--format auto` overrides the interactive explorer that list commands open by default in a terminal. For a single exchange, the output is the prompt followed by the agent's answer.